**Tooling config that Claude Code won't treat as an ordinary edit**

A write to `pyrightconfig.json`, `.ripgreprc`, `gradle-wrapper.properties`, or `maven-wrapper.properties` is prompted in Claude Code's `default` and `acceptEdits` modes, routed to the classifier in `auto`, and allowed in `bypassPermissions`. That handling extends to `.pre-commit-config.yaml`, `lefthook.yml`, `lefthook.yaml`, `.lefthook.yml`, `.lefthook.yaml`, `.bazelrc`, `.bazelversion`, and `.bazeliskrc`. It also covers `.npmrc`, `.yarnrc`, `.yarnrc.yml`, `.pnpmfile.cjs`, `bunfig.toml`, `.bunfig.toml`, `.pnp.cjs`, `.pnp.js`, `.pnp.loader.mjs`, and `.pnp.data.json`. Claude Code classes every one as a protected file.